**Phished connector: two recipient delete tools**

The Phished connector for Claude lists two separate tools for removing a recipient from a Phished tenant, the user's own Phished environment:

- `delete-recipient`
- `delete-recipient-by-email`

Both appear in the tool list on the connector's Claude Marketplace page on claude.com. The same list includes `create-recipient`, the tool that adds a recipient to the tenant.